**Q: I'm a new admin for Claude Desktop on 3P. Where do I set up the cost-tracking labels that users fill in, and what does the configuration look like?**

Those labels are usage tags (beta, Claude Desktop 18.57950.1 or later), and you define them in the `usageTags` setting, an array with one object per tag:

```json
{
  "usageTags": [
    {
      "name": "client",
      "required": true,
      "chatsAndSessions": "required",
      "header": "X-Client"
    },
    {
      "name": "team",
      "values": ["Audit", "Tax"],
      "chatsAndSessions": "optional"
    }
  ]
}
```

Here `client` accepts any text, must be filled in to create a project, is required on chats, sessions, and scheduled tasks outside projects, and travels to your model provider in the `X-Client` header. The `team` tag offers two choices, Audit and Tax, and is optional outside projects. Versions before 19.28495.1 ignore `chatsAndSessions` and `header`.